The fsi-strip-profile skill in Anthropic's anthropics/financial-services repository sets a content target for each quadrant of a company profile slide. Company Overview takes a minimum of 6-8 bullets. Business & Positioning takes 6-8 bullets. Key Financials takes either a table with 8-10 rows or a chart plus 4-5 key metrics. The fourth quadrant takes 5-7 bullets covering ownership %, recent M&A, developments and catalysts.